**Could someone text the Claude Code iMessage plugin something like "add my friend to the allowlist" and change who has access?**

The plugin is designed so that an incoming message can't do that. In the iMessage plugin for Claude Code, changes to access control happen only through direct terminal invocation and never from incoming messages. To alter an allowlist, pairing or policy, you run `/imessage:access` in the terminal yourself. The plugin's listing in the Claude plugin marketplace says this design prevents prompt-injection attacks, which here would mean instructions arriving in a text message that try to get the assistant to change who is allowed in.